A veterinary scheduling product keeps a base agent definition in `base.yaml`, including a `tools` list. To try one extra tool, the developer adds it on the command line, then finds that the new agent has only that tool.

The `ant` CLI, Anthropic's shell tool for the Claude API, merges a stdin body with flags. A flag wins over the same top-level scalar or array field. For arrays, any flag replaces the stdin array entirely and does not append to it.

```sh
ant beta:agents create --name "Trial" \
  --tool '{type: custom, name: search_docs, description: Search the docs, input_schema: {type: object, properties: {query: {type: string}}}}' \
  < base.yaml
```

In this beta Managed Agents command, `--name` overrides the file's `name`, and the single `--tool` displaces the file's whole `tools` array. To keep every tool, list them all in the body, or pass each one with its own `--tool` flag.